`WorkloadIdentityError` is the error that the Anthropic SDK raises when a Workload Identity Federation (WIF) token exchange at `POST /v1/oauth/token` fails. The endpoint answers in the standard Claude API error shape, and the error exposes the HTTP status plus the details from the response body. Five languages use another type: `Anthropic::Credentials::WorkloadIdentityError` in Ruby, `error` in Go, `UnexpectedStatusCodeException` in Java, `WorkloadIdentityException` in C#, and `OAuthException` in PHP. Every SDK other than C# and PHP also supplies the request ID, either on the error, in the exception's response headers, or within the message text.